An organization that wants to run Claude Mythos 5, Claude Mythos 5.1 or Claude Mythos 5.2 starts with an application, since these three models are listed with limited availability. The application goes to the Anthropic verification program that matches the organization's use case, and the Cyber Verification Program is one example. Availability restricted to verified organizations in this way is what Anthropic calls limited access.